The `ANTHROPIC_API_KEY` variable has to be unset in a shell used for organization administration with Claude's `ant` CLI. As long as it is set, the SDK and the CLI use the key and not the admin token. With the key unset and the token exported, both send that token on every call from the shell, whichever profile (stored sign-in) is active.

```bash
unset ANTHROPIC_API_KEY
ant auth login --profile admin --admin
export ANTHROPIC_AUTH_TOKEN=$(ant auth print-credentials \
  --profile admin --access-token)
```